Kenji maintains a data pipeline, and his repository is set up so that a formatter fires automatically while Claude Code works in his terminal. When he hands a task to Claude through Slack, his written rules are picked up but the automatic formatting step never happens.

That split is expected in Claude Tag, Anthropic's Slack app. Once Claude finishes cloning a repository into the session's sandbox, four things load:

- `CLAUDE.md`
- `.claude/CLAUDE.md`
- `.claude/rules/*.md`
- the skills in `.claude/skills/`

Hooks are the exception. Hooks defined in the repository's `.claude/settings.json` don't run in a Claude Tag session, even though the file is checked in. Kenji's formatter is such a hook, so he can't count on it there. He can rely on the instruction files, rules and skills, since those load after the clone.